A technical writer documenting a lookup box has to explain what it searches by default and how many matches it returns. For Canopy, the project management app specified in the build plan of Anthropic's archived `riv2025-long-horizon-coding-agent-demo` repository, two Zod schemas in `search.ts` define the request and the response:

```typescript
export const SearchQuerySchema = z.object({
  q: z.string().min(1),
  projectId: z.string().uuid().optional(),
  type: z.enum(['issues', 'projects', 'all']).default('all'),
  limit: z.number().int().min(1).max(50).default(20),
});

export const SearchResultSchema = z.object({
  issues: z.array(IssueSchema).default([]),
  projects: z.array(ProjectSchema).default([]),
  total: z.number(),
});
```

The query text `q` cannot be empty, and `projectId` is optional. `type` defaults to `'all'`, with `'issues'` and `'projects'` as the alternatives. `limit` runs from 1 to 50 and defaults to 20. Results arrive as separate `issues` and `projects` arrays, each empty by default, plus a numeric `total`.